**Q: Is there a hook for when a session gains another working directory partway through?**

Yes, it is called `DirectoryAdded`. Version 0.3.219 of the Claude Agent SDK for TypeScript added this lifecycle hook event to the control protocol. It fires when a new working directory is registered mid-session.

A host that displays the directories a session works in, for example, can use `DirectoryAdded` as its cue to refresh that display. The trigger is a registration that happens during the session. You need version 0.3.219 or later, because the control protocol did not have this event before then.